A platform engineer, Anil, curated a plugin marketplace for his company's Claude Code users. Two developers once installed the same plugin a week apart and ended up with different code, because the plugin's repository had moved on in between. He wanted everyone on the exact revision he had tested.

Claude Code 2.1.14 (January 20, 2026) added support for pinning plugins to specific git commit SHAs. A SHA is the identifier of one commit, so a marketplace entry pinned this way could install an exact version. Anil pinned each entry to the commit he had tested.

That release also added search to the installed plugins list. Typing in the list filtered it by name or description, which helped developers with many plugins find the one Anil was asking about.